**Output shape in a Claude API prompt**

An output shape is a description, placed in the prompt, of the form the response should take. It works best when an example accompanies it. Once the shape is specified, Claude stops narrating its way to the answer and writes the requested form. That removes output tokens, and since the model writes them one at a time, the request finishes sooner.